`docket-watcher` is a scheduled agent in `litigation-legal`, the Litigation Counsel Plugin of Anthropic's claude-for-legal repository. The plugin separates such agents from interactive commands, which run when invoked while counsel is working a matter. With a default cadence of weekly, `docket-watcher` watches court dockets for matters in the active portfolio, pulls new filings, computes candidate deadlines, and cross-references each matter's history and deliverables. The plugin's README notes that scheduled-tasks integration needs an MCP server that is not bundled and that no automatic scheduling is shipped.